Patrick Collison, CEO of Stripe, said on the claude.com series Office Hours with Boris Cherny: “Stripe operates with five and a half nines of reliability. At the same time, we want to be developing and launching new products and features extremely quickly.” He described one Stripe engineer who merged 600 AI-written pull requests in six months with a single revert, a revert being the undoing of a merged change. Collison also said he expects AI to raise the quality of Stripe's code.